Diego is adapting test-generation code for a school enrollment chatbot. His own version saves only the inner text of the plan that Claude writes, and he wonders what form the saved plan should take before he reuses it.

The Claude Cookbook's Python notebook "Generate synthetic test data for your prompt template", which uses `claude-sonnet-5-5`, stores the plan with its tags on. The regular expression's capture group holds only the text between `<planning>` and `</planning>`, so the notebook strips surrounding whitespace and wraps the text again, each tag on its own line:

```python
planning_match = re.search(r"<planning>(.*?)</planning>", result, re.DOTALL)
if planning_match and not planning_text:
    planning_text = "<planning>\n" + planning_match.group(1).strip() + "\n</planning>"
```

Here `result` is Claude's response, and the assignment runs only when no plan is stored yet. The tagged string is what gets edited and passed as the third argument to the notebook's `get_test_data` helper.